Bringing someone onto a nonprofit team involves work before the hire, work after it, and the questions a new person asks. The Claude Academy tutorial "Hire and onboard a new team member with Claude" gives Claude a job at each point: assembling a hiring packet (job post, interview guide, screening rubric), laying out the first 90 days, and replying to the new development associate from the handbook. The product shown across these three stages is Claude Cowork.